**Q: Which account pays for our Claude for Government organization, and is there a cap on spending? A coworker mentioned a billing tab, but I can't find one.**

The **Billing** page of the Claude for Government organization admin portal answers both questions. It shows the billing account that funds your organization and any spend caps.

Not seeing the tab doesn't necessarily mean something is broken. The Billing tab appears in the portal's navigation only when it applies to your organization, so an owner of one organization may have it while an owner of another does not. The Group mappings tab is conditional in the same way. The portal itself is open to Owners, Primary Owners and tenant administrators.